Scheduled tasks in Claude run a prompt at a set time, with access to everything the user has connected. In Claude Cowork this combines with Skills, the instruction files for repeatable tasks: a Skill the user has written can run every weekday at 9am without the user starting it. To set up a scheduled task, the user asks Claude in any conversation.